**Q: How does the science lesson plan outline in `k12-lesson-differentiation` map to sections and block types?**

The science reference for Anthropic's `k12-lesson-differentiation` skill includes a markdown outline that defines the content and order of the `sections` in the teacher plan (`id: teacher_plan`). Each `##` heading in the outline, such as `## Learning Objective` or `## Tier Grouping`, becomes one section, and the body under the heading becomes that section's blocks.

Three block types are assigned to particular content. `from_shared` blocks hold the PE (Performance Expectation), the misconceptions and the exit ticket. `phase_header` blocks mark the lesson phases. `labeled` blocks carry the bold fields of the outline.